**The `policy/` directory of the fraud-detection skill**

`policy/` holds the un-keyed prose used by the fraud-detection skill in Anthropic's anthropics/healthcare repository, such as the NCCI manual and MLN articles. Each PDF is fetched with curl and converted with `pdftotext -layout` to `policy/<name>.txt`, and the files remain on disk as `policy/*.{pdf,txt}`. They get no DuckDB table. Adjudicate prompts cite them by name, and nothing queries them by key. The database `reference.duckdb` is reserved for keyed tables that detectors join against, on keys like HCPCS, NPI, ICD-10 and county.